**Q: What arguments does `handle_item()` need inside the container? Do I parse the session ID and pass it myself?**

None are needed. In a per-session Claude Managed Agents sandbox (beta), the Python SDK's `handle_item()` called without arguments picks up the `ANTHROPIC_*` variables a spawn script forwards, such as `ANTHROPIC_SESSION_ID` and `ANTHROPIC_WORK_ID`. It authenticates with `ANTHROPIC_WORK_SECRET`, the per-session secret, so the client is created with no credential:

```python
import asyncio
from anthropic import AsyncAnthropic
from anthropic.lib.environments import EnvironmentWorker

async def main() -> None:
    async with AsyncAnthropic() as client:
        worker = EnvironmentWorker(client, workdir="/workspace")
        await worker.handle_item()

asyncio.run(main())
```

Running on the secret alone takes Python SDK 1.5.0 or later.